Impatient users double-click the export button in Farid's MCP App, an interactive UI rendered in Claude, and nobody can tell whether the save worked. He needs a handler that ignores extra clicks, reports each outcome, and disappears where Claude offers no downloads.

This TypeScript pattern uses `app.downloadFile` (`@modelcontextprotocol/ext-apps` 1.1.2 or later). Here `app` is a connected `App`, and the HTML has `<button id="export">` and an element with `id="status"`:

```ts
const button = document.querySelector("#export");
const status = document.querySelector("#status");

if (app.getHostCapabilities()?.downloadFile) {
  let waiting = false;
  button?.addEventListener("click", async () => {
    if (waiting) {
      return;
    }
    waiting = true;
    let message = "Download started.";
    try {
      const { isError } = await app.downloadFile(
        {
          contents: [
            {
              type: "resource",
              resource: {
                uri: "file:///shopping-list.csv",
                mimeType: "text/csv",
                text: "item,quantity\nmilk,2\n"
              }
            }
          ]
        },
        { timeout: 600_000 }
      );
      if (isError) {
        message = "The download didn't finish.";
      }
    } catch {
      message = "The download couldn't be confirmed.";
    }
    waiting = false;
    if (status) {
      status.textContent = message;
    }
  });
} else {
  button?.remove();
}
```

The `waiting` flag makes clicks harmless while a request is pending, and `catch` handles a rejected promise.